# Pull Request: Java Progress Tracker for Workflow Runs

**Summary.** This change adds a tracker to our Java client for Claude Managed Agents (beta). It follows workflow runs, which are executions of agent-written programs that divide work into named stages called phases and run agents in session threads.

**Phase labels.** Neither `workflow_run.phase_started` nor `workflow_run.phase_ended` carries a phase name. The tracker stores `phases` from `workflow_run.created` and looks up each event's `workflowRunPhaseId` (`workflow_run_phase_id` in JSON) among the stored `id` values.

**Pairing.** An end event's `phaseStartedId` (`phase_started_id`) equals the `id` of the start event that it closes, so open phases live in a map keyed by that `id`.

**Why a map and not a single "current phase" field.** Phases run one at a time, in listed order, each at most once, but the API makes no guarantee of it. The tracker therefore accepts:

- two or more phases open together;
- a phase ID that `phases` lacks, which it displays as the raw ID;
- a listed phase that never starts, even when the run completes.

**Thread ownership.** A thread joins a run's set when its `session.thread_created` event has that run's `workflowRunId`. Later status events identify their thread by `sessionThreadId` (`session_thread_id`), which the tracker checks against the set.

**Empty run IDs.** Run IDs look like `wrun_…`. In Java, `workflowRunId` is `Optional.empty()` in exactly one `workflow_run.*` case: a `workflow_run.error` for which no run was created. The tracker logs that event and creates no entry. Teammates porting this code will meet `None` in Python and Rust, `nil` in Ruby and `""` in Go, and the field is spelled `workflowRunID` in PHP and `WorkflowRunID` in C# and Go.